A developer maintaining a newsroom's editing tool needs to reach an API path for which the Go library has no typed method. His first draft uses a bare HTTP call, and he is now rewriting retry logic that the rest of the tool gets from its client.

The Anthropic Go SDK can send requests to undocumented endpoints through general methods named for HTTP verbs, including `client.Get` and `client.Post`. These calls honor the `RequestOptions` configured on the client, meaning the settings passed to `anthropic.NewClient`, and retries are among them.

```go
var params map[string]any
var result *http.Response

err := client.Post(context.Background(), "/unspecified", params, &result)
if err != nil {
	panic(err)
}
```

The path `/unspecified` stands in for the real endpoint. The method takes a context, the path, the params and a pointer to the result, and it returns an error.